The `organization` namespace holds the Claude Enterprise Plugins API in Anthropic's tools. The SDK spelling is `client.organization`, with `client.Organization` in C# and Go, `client.organization()` in Java and Rust, and `$client->organization` in PHP. The `ant` CLI uses `ant organization`. In Python:

```python
plugins = client.organization.plugins.list(owner_type="organization", limit=20)
```

Where the SDK or CLI fetches further pages automatically, `limit` (`Limit` in C# and Go, `.limit()` in Java and Rust) sets how large each page is and places no cap on the total.